Two developers share a repository whose only instruction file is `AGENTS.md`, and both run Claude Code v2.1.278. Lena's sessions follow the file. Marcus, whose sessions go through Amazon Bedrock, has to repeat the build conventions every time.

The version explains the difference. Direct reading of `AGENTS.md` requires Claude Code v2.1.277 or later, but before v2.1.281 some sessions still read `CLAUDE.md` files only, such as those on Amazon Bedrock or with telemetry disabled. Marcus should update Claude Code to v2.1.281 or later.

If he can't update yet, an import gives Claude the same content. He adds a `CLAUDE.md` beside `AGENTS.md` with one line:

```markdown
@AGENTS.md
```

In his next session he runs `/context all` and confirms that `CLAUDE.md` appears under **Memory files**.